**Q: Is thinking-block validation a setting on my Anthropic account, or does it change with the model I call?**

It changes with the model. The preserved-thinking check compares each replayed `thinking` block's `signature` with the system prompt, tools and earlier messages you send back. Claude Fable 5.2, Claude Mythos 5.2 and the 5.6 models enforce it for every account, and they have no record-only mode that would note a mismatch and let the request through. Claude Mythos 5.1 enforces it by default. On Claude Fable 5.1, Claude Opus 5.5, Claude Sonnet 5.5 and Claude Haiku 5.5, a failing request with `prefix_mismatch_behavior` unset might or might not get a 400. A model without preserved thinking never runs the check.